**I uploaded a PDF with the Java SDK. How do I point a Claude message at it?**

*The upload to the Files API worked and I have the result object, but I'm unsure how it connects to a message.*

Build a document block from the file's ID. In the Anthropic Java SDK that block is `DocumentBlockParam`, and its builder has a `fileSource` method that takes the ID from the `FileMetadata` your upload returned:

```java
FileMetadata meta = client.files().upload(
    FileUploadParams.builder()
        .file(Paths.get("/path/to/doc.pdf"))
        .build());

DocumentBlockParam doc = DocumentBlockParam.builder()
    .fileSource(meta.id())
    .build();
```

The resulting `doc` is how the message references the file. Import it from `com.anthropic.models.messages`. This pattern uses `client.files()` with no beta header, on Java SDK 2.56.0 or later.